After a conversation spent explaining to Claude where her literacy nonprofit keeps its records, a program manager opens a blank document to copy everything down. She worries that she will have to repeat the whole explanation next month.

Claude's memory is what holds this information in the Claude Academy tutorial "Claude for nonprofits in action: getting started." An operations lead asks Claude to learn where her organization keeps everything. She answers a few quick rounds of questions and connects the one tool that Claude can't reach yet. With those steps finished, Claude saves the map, meaning its picture of where the organization keeps things, to memory. Saving the map is what lets the explanation happen once. The program manager can run the same sequence with Claude: ask, answer, connect what is missing, and have Claude save the map for later tasks.